**Q: I assume the DER SPIEGEL NSDAP archive plugin for Claude exposes a single search tool and nothing else. Correct?**

No, it has four tools. The Claude marketplace listing for "NSDAP Archiv - DER SPIEGEL", a plugin for searching for members of the NSDAP (the Nazi Party), names them as follows:

- `answer_background_question`
- `get_feedback_contact`
- `get_membership_record`
- `search_membership_records`

Only `search_membership_records` has "search" in its name. It and `get_membership_record` both refer to membership records, the Nazi Party records that DER SPIEGEL has made searchable according to the listing. The names of the other two tools refer to background questions and to a feedback contact.